An engineer at a logistics company renames workspaces from a script and then makes a second call to see whether the change took hold. She would like to confirm the result from the first call alone.

The Update Workspace endpoint of the Claude API already gives her that. A successful `POST /v1/organizations/workspaces/{workspace_id}` returns HTTP 200 with a Workspace object describing the workspace. The example response contains `id`, `archived_at`, `compartment_id`, `created_at`, `data_residency`, `display_color`, `external_key_id`, `name`, `tags`, `type` and `user_profile_id`.

```bash
curl https://api.anthropic.com/v1/organizations/workspaces/$WORKSPACE_ID \
    -H 'Content-Type: application/json' \
    -H 'anthropic-version: 2026-10-21' \
    -H "Authorization: Bearer $ANTHROPIC_API_KEY" \
    -d '{"name": "Workspace Name"}'
```

Her script can check for status 200 and compare the returned `name` with the one it sent. The same object also holds `tags` and `display_color`, so changes to those fields can be checked in the same way.